**Questions and Answers: Applications and Existing Services in the Ankra Plugin**

*Which part of the Ankra plugin for Claude gets source code running on a cluster?*
The `ankra-applications` skill does. It starts from code in a Git repository and ends with a running deployment on one or many Ankra clusters. Registering the application is within its scope, as are the generated Dockerfile, the generated chart and the generated `.ankra/pipeline.yaml` for Ankra Pipelines.

*How does an application reach a registry or database?*
That is the role of the `ankra-app-integrations` skill. It connects an application to services and secrets that an Ankra organisation already has. Examples include a container registry such as Harbor, a database, an object store and an LLM gateway such as LiteLLM or vLLM.

*Is there a slash command for the same kind of task?*
Yes, `/ankra-connect-app`. It joins an application to an existing platform service and that service's secrets. The marketplace listing names LiteLLM, Harbor, a database and an internal API as examples.

*Are these two described as creating new services?*
No. Both descriptions refer to services that already exist.

*Why does LiteLLM also appear under `ankra-ai-agents`?*
It plays a different role there. The `ankra-ai-agents` skill runs and governs Ankra's own AI agents, and it covers the choice of model provider and catalogue. That choice can be Ankra, Anthropic, OpenRouter or an OpenAI-compatible endpoint, and LiteLLM and vLLM are examples of the last option. In `ankra-app-integrations`, the party being connected to LiteLLM or vLLM is an application.